**End-to-End Accuracy in the Claude Cookbook RAG guide**

End-to-End Accuracy is the number of correct answers divided by the total number of questions. In the Claude Cookbook's retrieval augmented generation (RAG) guide, it evaluates the entire RAG pipeline, from retrieval of document chunks to generation of the answer. This scope sets it apart from the guide's four other metrics (Precision, Recall, F1 Score and Mean Reciprocal Rank), which assess retrieval.